**Giving a Spring AI chatbot memory and MCP tools**

Remembering earlier messages and calling tools from Model Context Protocol (MCP) servers are both arranged in a single builder chain in the Java Brave Search chatbot example:

```java
var chatClient = chatClientBuilder
    .defaultSystem("You are useful assistant, expert in AI and Java.")
    .defaultTools(SyncMcpToolCallbackProvider.builder().mcpClients(mcpSyncClients).build())
    .defaultAdvisors(MessageChatMemoryAdvisor.builder(MessageWindowChatMemory.builder().build()).build())
    .build();
```

Tool access comes from handing the sync MCP clients to `SyncMcpToolCallbackProvider`. Memory of the conversation is kept by `MessageWindowChatMemory`, wrapped in a `MessageChatMemoryAdvisor`. The object that results is a Spring AI ChatClient.